Fundraising & Valuation is a part of the initiating-coverage skill's report template (equity-research plugin, Anthropic's anthropics/financial-services repository) that is marked for private companies. It opens with a fundraising history table whose columns are round, date, amount, valuation and lead investor(s), with rows for Seed, Series A, Series B and later rounds. A valuation evolution chart then shows how the valuation progressed over time. It ends with three current valuation metrics: the latest valuation, the implied valuation multiple and a comparison to public peers.